Oluwaseun is building an internal tool that opens Datadog incidents and also searches logs. He assumed one request format would fit both, but the two bodies look nothing alike.

The Datadog API reference in the `datadog-api` skill of Anthropic's claude-tag-plugins repository explains the split. It says v2 collection endpoints (incidents, users, downtime, notebooks, spans) use a JSON:API envelope, an outer `data` wrapper around the payload:

```
{"data": {"type": "...", "attributes": {...}}}
```

On lists, the wrapper holds an array: `{"data": [...]}`.

The v2 logs and events search endpoints skip the wrapper and use a flat shape:

```
{"filter": ..., "page": ...}
```

Oluwaseun's incident request therefore puts `"type":"incidents"` and its fields under `data`, while his log search sends `filter` and `page` at the top level. Span search is a search that still uses the envelope.